Roughly 5% of sessions fell under three non-work kinds of use taken together: companionship-style conversations, hobbies, and personal assistance. Their presence means the data is not a pure picture of workplace activity, although it was drawn from external organizations rather than from individuals. Anthropic listed this mix of work and personal use among the limitations of "How people are using Claude Cowork," its study of Claude Cowork sessions sampled May 11–31, 2026.